Response one of a Claude API conversation reports a code execution sandbox, and response two says nothing about it. Hand-written loop code should not read that silence as a reason to clear its saved ID, because a later response may simply lack the field. Request three still sends the ID from response one, since a resumed turn without it would run in a new container. The ID goes in the `container` parameter, and with Skills the shape is `container={"id": <id>, "skills": [...]}`.